**Does a new MCP authorization topic get its own group?**

Usually it does not. A new Model Context Protocol (MCP) authorization subject receives no dedicated channel, recurring meeting or chartered sub-group. People with an existing side meeting can keep it and report results by requesting an agenda slot on the regular call. Only when a deliverable truly requires decision rights of its own does proposing a separate Working Group, via the standard process, come into play, and that route is exceptional. This policy belongs to the MCP Authorization Interest Group.